`permissions.blockReadsOutsideWorkingDirectories` is a Claude Code setting (v2.1.257 or later) that makes Claude's file tools refuse reads outside your working directories. When it is `true` and sandboxing is on, it also covers sandboxed commands. Apart from paths Claude Code re-opens, they can't read your home directory, `/Users`, `/home`, `/root`, `/Volumes`, `/mnt`, `/media`, `/run/media`, or `/srv`. In three cases the block skips sandboxed commands while the file tools go on enforcing it: `sandbox.filesystem.disabled` has switched filesystem isolation off, `allowManagedReadPathsOnly` is set, or the path of the directory where you launched Claude Code contains a glob character such as `*`, `?`, or `[`.